A 67% increase in pull requests merged per engineer per day is the internal result Anthropic reported as Claude Code adoption grew among its own engineers. The number describes Anthropic's teams and is the company's own claim. It was published on January 29, 2026, in the post that introduced contribution metrics in Claude Code, a feature for measuring Claude Code's effect on team velocity.